Archiving falls to different parties depending on how a thread came about in a Claude Managed Agents (beta) session. When the server archives a thread by the time a background program's run ends, and the agent could never send it a follow-up message, that thread belonged to a workflow run. When a thread stays open to further messages from the agent until the developer archives it, it belongs to a subagent, an agent that received a task directly from the session's agent.